A customer-managed encryption key in AWS KMS, used by a workspace on Claude Platform, is called by Anthropic from AWS account `915198916910`. That differs from `804820989669`, the account that assumes your IAM roles for EFS customer-owned storage on Amazon S3 (Enterprise Frontier Safeguards, in beta). When the workspace uses such a key and your resource control policy (RCP) statement denies AWS KMS actions to outside principals, the exception has to include `915198916910` as well.